# Worked example: preparing a sales kickoff in Claude

This example follows a hypothetical sales manager on a Team plan who uses features that Anthropic described on October 8, 2026. Claude Dashboards and Claude Motion were both in beta at that date.

**Getting the numbers.** The company's data sits in Snowflake, one of the platforms that Claude Dashboards connects to, along with others such as Amazon Redshift, BigQuery, ClickHouse, and Databricks. She asks in plain language: "Build a dashboard of this quarter's revenue by region." Claude pulls the answers from the data, builds the dashboard, and keeps it current as the data changes. Because Dashboards works with other connectors, she can also request one for her Salesforce opportunities.

**Checking them.** Dashboards suits quick, exploratory questions, so she follows up by asking how this week's signups compare with last month's. One figure surprises her. She clicks it to see the query behind it and asks Claude to explain it. The chart also shows when its data was last refreshed.

**Animating a point.** She types "/motion" in the message box to bring up Claude Motion and writes, "Animate how our pricing plans compare for the sales kickoff." The animation plays like a short video. After adjusting it in the editor, she downloads it as an MP4 file.

**Finishing the deck.** Her last request is "Turn these notes into a deck for Monday." She edits the deck in the Claude mobile app, where docs and designs can be changed too. For delivery, PowerPoint and PDF downloads keep the formatting from the editor, and the deck can go straight to Google Slides as an editable file.